**Writing `./*` in place of `*`**

Swapping `*` for `./*` is one example of a fix that Claude Code offers when a file shares its name with a command option. In that situation the command has not been executed, so it needs to be run again with whichever correction the message gives. The error that calls for this change reads `not run: a file here has the name of this option`.